A newly appointed Owner at an architecture firm, Lucia needs the design group to have Claude reach the shared drive while other groups do not. She has been hunting for the right screen and has also been emailing designers one by one, asking them to sign in to the drive.

In Claude Enterprise, the connectors she adds and each group's connector scoping live with the groups and their role assignments in Organization settings. A connector is what gives Claude access to the drive.

The emails concern the member gate, the step where each member connects their own account. With enterprise-managed authorization (EMA), access is provisioned through the organization's identity provider, and Lucia sets up that gate centrally in Organization settings too. EMA is available only for connectors whose provider has built support for it, so other connectors still need each member to connect.